Getting from a fresh installation to a repaired bug, giving Claude the rules that govern a particular codebase, and growing one agent into a fleet used by a team are the three stages a viewer sees in a single hour. Anthropic's Claude Code specialist team covers this progression in the on-demand webinar "Claude Code: Foundations".